An e-commerce coordinator at a toy brand notices that her daily ad budget is often gone by lunchtime, that weak campaigns hold money the strong ones could use, and that the headlines have not changed in months.

The listing for Adspirer Retail Media Ads, a Claude marketplace plugin for Amazon Ads and Walmart Connect, names functions that match each complaint. For the early burn, the plugin paces spend across the day and manages bids, placement multipliers and dayparting (scheduling by time of day). For the misallocated money, it shifts budget toward what is converting. For the stale text, it writes and refreshes ad copy and headlines. The listing adds that it "flags anything that needs a human call," and that changes affecting spend need her approval.